A research agent on Sonnet 5.5 reads dozens of papers per session, and its developer wrote a routine that replaces old turns with a summary when history grows long. He suspects that any shrinking of context, wherever it happens, would break the model's earlier reasoning.

Where it happens decides the outcome. Sonnet 5.5 has preserved thinking, under which the Claude API checks each `thinking` block's `signature` against the conversation. The comparison uses the conversation as the client sent it. His routine is client-side compaction: it changes what is sent, so it counts as an edit and leads to lost reasoning (`drop_block`) or a failed request (`error`).

The API's own server-side threshold compaction and context editing never count as edits. He can retire the summarizing routine, keep his requests append-only, and rely on those server-side features to manage context.